**Q: Finance handed me a budget and our Claude API bill is over it. Should my first move be switching to a cheaper model?**

Make that your last move. Changing the model is the easiest lever to pull, but it directly limits how intelligent your product can be. Take the free wins first:

- Prompt caching reuses tokens on later turns instead of reprocessing them.
- Input token management lets the model discover context through tools.
- Agent-loop efficiency keeps multi-turn context from compounding.
- Output token management gives the model tighter generation constraints.
- The Batch API defers non-interactive work to an asynchronous queue at 50% off.

These levers cut cost around a fixed model, so your intelligence ceiling stays as high as possible. Get a working eval and a baseline first, so that you can measure each change.